**We already have a commitment with Anthropic and we're looking at Glean. Where do we buy it, and can what we've committed go toward it?**

Glean, the context platform for enterprise AI that includes Glean Assistant and Glean Agents, is available through the Claude Marketplace. An organization with an existing Anthropic commitment can apply that commitment to the purchase, so yours can be used there. The Glean listing in the Claude Marketplace offers a "Request to buy" option, and it invites organizations to contact the team to find the right path for them. Applying a commitment is conditional on already having one with Anthropic.